**The `claude_plugin_archive_accessed` activity**

`claude_plugin_archive_accessed` is an event in the Compliance API's Activity Feed, the record of events in a Claude Enterprise organization. It marks a download of a plugin's files from a member's personal marketplace. Among all the read calls in the Admin API's Plugins API, that download is the only one the feed can record. Reads such as listing plugins or retrieving a marketplace don't appear there.